# Troubleshooting: Claude Tag ignores every mention in one Slack workspace

**Symptom.** Claude Tag, the Claude app that people reach in Slack by mentioning `@Claude`, stops reacting and replying. The silence covers every channel and every direct message in the workspace, and nobody changed anything on the Claude side.

**Likely cause.** The app has lost its authorization for the workspace. Slack can revoke that authorization without any action by an admin, so the absence of a recent change in either product doesn't rule this cause out.

**Fix.** Reinstall the Claude app on top of the install that is already there.

> **Warning:** Don't uninstall the app first. Uninstalling deletes the workspace's Claude data.

1. A Slack workspace admin opens Claude for Slack at https://claude.com/claude-for-slack and selects **Add to Slack**.
2. The admin approves the consent screen that Slack presents. Slack may display **Unapproved permissions requested** at this point instead of finishing the install, in which case the reinstall isn't complete.
3. Someone mentions `@Claude` anywhere in the workspace to test the result.

**Reading the test.**

| What the mention gets | What it means |
| :- | :- |
| A reaction and a reply | The reinstall worked. |
| A reply saying the workspace isn't set up | The workspace has to be paired with your Claude organization again. |

These steps apply to an install in a single workspace. When all workspaces of a Slack Enterprise Grid go quiet together, the organization-level install has lost its authorization and is the one to reinstall.